While sketching a data-flow diagram for a museum audio-guide generator, an engineer gets stuck on one arrow. Anthropic writes safety records for his Claude Platform workspace into a bucket that his company owns, and the company has supplied its own encryption key. He isn't sure whether to draw the encryption step before or after the data lands in the bucket.

It goes before. His workspace uses Enterprise Frontier Safeguards (EFS), a beta form of zero data retention in which the workspace's Sealed Safety Data is written to storage that the customer owns. The key comes through customer-managed encryption keys (CMEK). When a key is attached to an EFS workspace, Anthropic encrypts the Sealed Safety Data under the customer's key and then writes it to the customer's bucket. The diagram should show encryption under his company's key first, followed by the write.